**curl gives me an HTTP/2 protocol error, or sometimes nothing at all, with `Bearer $(ant auth print-credentials)`. Is my login broken?**

The missing flag explains those symptoms. Run with no flags, the Anthropic CLI's `ant auth print-credentials` prints the entire credentials JSON, not the bare token. Placing that JSON in an `Authorization` header yields an empty response or an HTTP/2 protocol error. For headers, always add `--access-token`:

```sh
-H "Authorization: Bearer $(ant auth print-credentials --access-token)"
```

That form prints only the token. It always reads from the profile you name, or from the active profile otherwise. An `ANTHROPIC_API_KEY` set in your environment doesn't override credential printing, so you get the profile's OAuth token even when a key is exported.